# Disconnecting a Slack workspace from Claude Tag

Claude Tag is Claude working inside Slack. For each paired workspace, Anthropic keeps a record of that work apart from the messages in Slack. An Owner of the Claude organization deletes a workspace's record by disconnecting the workspace.

**What is deleted.** A disconnect removes the following:

- The workspace's sessions and transcripts, meaning the records of each thread's, channel's, or direct message's work. Members' direct-message conversations there are included.
- Channel, workspace, and direct-message memory, which are the notes Claude saves.
- Routines (scheduled and run-once tasks) set up in the workspace's channels, and the artifacts published from them.
- Scopes, which hold the workspace's and channels' settings, along with their instructions and bundle bindings.
- Members' account links between Slack and Claude.

Two exceptions apply. On Enterprise Grid, account links stay while another workspace in that Grid, or the Grid itself, is still connected to the organization. Pairing the same workspace to the same organization again within a few minutes can also cancel the deletion.

**What stays.** The Slack app remains installed and keeps its installation credential, the token it uses to read and post, so a workspace admin can pair again. Bundles stay, since they belong to the organization and not to a workspace. Routines that members set up in one-to-one direct messages stay, and so does whatever Claude posted in Slack.

**When Claude stops responding.** Channels and direct messages stop at different times. Claude stops responding in channels immediately. One-to-one direct messages run on each member's own Claude account, and they keep working until the deletion removes that member's account link.